**Community Funding NZ shows a closing date for a round we want to apply to. Since the data is kept up to date, I can treat that date as final, can't I?**

No, check it first. All Too Human's listing for Community Funding NZ says the data is kept fresh by the company's own crawler, a program that gathers information automatically, and is reviewed by All Too Human. The same listing carries a warning: "Deadlines and criteria can change, so always confirm on the funder's own website before applying." The warning covers criteria as well as dates, so confirm both on the funder's site before you submit your application.